A database administrator is handed two questions from a hospital's quality reporting form and assumes each is a quick query. The first is "what was the most recent glucose before the procedure?" and the second is "was aspirin prescribed at discharge?" Anthropic's April 8, 2026 article on Carta Healthcare uses these same questions to show that clinical registry abstraction, the conversion of patient records into standardized registry data, is not a simple database lookup. Answering the glucose question requires knowing the exact procedure start time and then finding a lab value that precedes it. Answering the aspirin question requires distinguishing a medication ordered for the patient to take home from one administered during the stay. A query that returns the newest glucose value, or any mention of aspirin, can therefore give a wrong answer to either question.